Uptycs's listing in Powered by Claude, Anthropic's curated directory of businesses that use Claude, makes claims about what its Claude-powered AI security assistant does for security teams. It says teams detect threats faster, investigate deeper, and respond confidently. The listing sums up the effect as "transforming hours of manual analysis into minutes."